**What exactly should I persist on my side when combining message threads with pause-and-resume?**

Three things: the token, the conversation and the complete blocks. With Resumable Messages (a Claude API beta, header `resumption-2026-10-08`) on a message thread, the thread stores the complete blocks on the server, while holding the resumption token is your job. The thread's server storage expires long before the token does, though, so your own copy of the conversation and the complete blocks is what lets you resume with the full conversation later.

One detail is easy to miss. When a turn ends without any complete block and you choose not to resume it, don't prune it. Keep its `assistant` message, with empty `content`, in your copy of the conversation.